A warehouse supervisor searches for the word "inventory" and knows it appears in hundreds of messages and files. He wants only what one colleague wrote, in one place, within a certain stretch of time.

Anthropic's enterprise-search plugin lets him narrow the query with filters. Its `search` skill supports five, which Claude extracts from the text of the query:

- `from:` filters by sender or author.
- `in:` filters by channel, folder or location.
- `after:` keeps only results after a date.
- `before:` keeps only results before a date.
- `type:` filters by content type: message, email, doc, thread or file.

The supervisor can name his colleague with `from:`, the channel or folder with `in:`, and bound the period by using `after:` and `before:` together. Adding `type:` with the value thread would restrict the results to threads.